Signals of dissatisfaction from real users powered a development flywheel that grew out of an evaluation system. That system, an eval system described as rubric-driven and replayable, had been built from real user projects before it evolved into the flywheel. This account appears in the session description for the Code w/ Claude 2026 session titled "Evals for taste: Hill-climbing a slide-generation agent".